# Lab exercise: find hidden history edits before adopting Claude Fable 5.2

**Who needs this:** developers whose code assembles the Messages API `messages` array itself. Skip it if Claude Code, claude.ai, Claude Managed Agents, or the Claude Agent SDK manages your history.

**Background:** on Claude Fable 5.2 and Claude Mythos 5.2, a `thinking` block is valid only against the `system` prompt, `tools`, and messages that preceded it. Editing an earlier turn invalidates the block, and by default the request fails this prefix check with a 400 error.

**Procedure**

1. Point one session at `claude-fable-5-2`.
2. Send the `thinking-binding-controls-2026-08-01` beta header and set `prefix_mismatch_behavior: "drop_block"`.
3. Return every `thinking` block unchanged on every turn. Empty blocks count too.
4. Log `input_transformations`.
5. Trace each `prefix_binding_mismatch` entry to the edit behind it and fix that edit.

**Typical repairs:** freeze `system` and `tools` at session start. Deliver later instruction or tool changes as `role: "system"` messages on platforms that offer mid-conversation system messages. Move trimming to the server, through compaction or context editing. The result is an append-only history.

**If you test with stored conversations:** replay each through the account that created it, or an account linked to that one. The API drops Claude Fable 5.2 thinking blocks that came from another account.

**Afterward:** choose a production value for `prefix_mismatch_behavior`. The default is `"error"`, which suits code where a mismatch can only be a bug. Keeping `"drop_block"` lets requests continue without the affected reasoning while repairs are under way, but dropping blocks can raise output tokens, so treat it as temporary. Whichever you pick, monitor the result: the 400 errors, or the `input_transformations` entries.